Saoirse maintains nightly scripts that drive Claude Code in SDK mode. She wants the process to shut down by itself once it has been sitting idle for a while, with nobody watching.

Claude Code 2.0.35 added the environment variable `CLAUDE_CODE_EXIT_AFTER_STOP_DELAY` for this. It automatically exits SDK mode after a specified idle duration, and the changelog describes it as "useful for automated workflows and scripts." Saoirse sets the variable in the environment that her scripts run in.

While reviewing the project she also looks for her old `ignorePatterns` entries in the project config. Version 2.0.35 explains where they went: it migrated `ignorePatterns` from project config to deny permissions in the localSettings, so that is the place to check.